# Memo to the certificate team: a root CA for our MCP tunnel

**Subject:** New certificate authority (CA) for the Claude Enterprise MCP tunnel on Docker Compose

Our tunnel runs on three Docker Compose hosts with a server certificate that we supplied ourselves. The CA that signed it is being replaced, and we need your help with the new one.

**What to create**

- Build the CA in our own certificate system.
- Make it a self-signed root CA.
- Meet all of the tunnel's CA certificate requirements, not a subset of them.
- Dedicate it to the tunnel rather than reusing a CA that serves other purposes.
- Save its certificate as `ca.crt` in a new directory, separate from the outgoing CA's file of the same name.

**What happens once you hand it over**

1. We add the new CA to the tunnel together with an Owner (someone with the Owner or Primary Owner role in claude.ai). Nothing issued from the new CA is deployed until this is done.
2. The server certificate is renewed from the new CA on every install. We check it using the `ca.crt` that you deliver.
3. We confirm that each host has stopped serving the old certificate. Our plan is to create the containers again on two hosts after copying the new files, which satisfies the condition for those hosts. On the third, we will instead look for `TLS certificate reloaded` in `docker compose logs --since 1h mcp-proxy`, with a time later than the copy. All three hosts must qualify before we move on.
4. We test the tunnel with a tool call, and an Owner revokes the old CA only after that test passes.